monday.com launched its rebuilt, agent-first product experience in May 2026. A claude.com article describes it as the most significant change in the company's history: the entire product was rebuilt around humans and agents working together, using already built-in context, workflows, boards, permissions, and governance. As of that article's date, August 20, 2026, monday's customers had had more than 5 million interactions with agents on the platform since launch.